A sign-in connection, Claude Platform's record of a lasting link between an OAuth app and a user's Claude account in the Sign in with Claude beta, is relevant in four situations. The app stores refresh tokens for its users. A user asks whether the app is linked to their account. Access for one user has to end, for example after a token leaks. A refresh that used to work returns an error. Two neighboring cases are handled differently: needing a user's details only at sign-in is plain sign-in, and an organization that linked the app for billing is managed as a linked customer.